**One message for volume and waiting time**

Sam runs a design team that takes requests from other departments through a Slack channel. Complaints have started about slow responses, and Sam suspects the real cause is that requests have doubled. He has no analytics database for any of this, only the messages themselves.

A single Claude Tag prompt covers both sides of the question. Sam pastes this in the requests channel:

```text
@Claude chart the volume of requests in this channel by week, and how long each waited for a first reply.
```

The prompt charts from Slack history alone, so the channel needs no connection for it. Claude reads the channel history, posts progress in the thread, and returns a chart with a short answer there, covering weekly request volume and the wait for a first reply.